`--user-profile-id` is the `ant` CLI flag that adds the `anthropic-user-profile-id` header, which attributes a Claude API request to an end customer through their `uprof_` user profile ID. The Anthropic SDKs offer the same option under these names:

| Language | Option |
| --- | --- |
| Python | `user_profile_id` |
| Java | `.userProfileId()` |
| PHP | `userProfileID` |
| C# and Go | `UserProfileID` |